**Q: Claude Code login fails on my work laptop with some certificate error. We're behind a corporate proxy. Does the tool give any hints?**

It began doing so in Claude Code 2.1.73, released March 11, 2026. That version added actionable guidance for cases where OAuth login or a connectivity check fails because of SSL certificate errors. The guidance covers corporate proxies, which matches your setup, and `NODE_EXTRA_CA_CERTS`.

Start by running `claude --version`. On 2.1.73 or later, retry the login and read the guidance that accompanies the failure. On an older version you won't get that guidance, so updating first gives you more to go on than the certificate error alone.